SDK version matters for async tools on the Claude Messages API because the feature adds two shapes to a request: the `status` field on a `tool_result` block and the wait tool entry in `tools`. The latest Anthropic SDK release has types for both, while an older installation may be missing them. A coding assistant that finds the types absent from a project should ask the user before upgrading the SDK.

```json
{ "type": "wait_20261101", "name": "wait", "max_wait_seconds": 600 }
```